**My MCP server ships as an npm package and I'm about to publish it to the MCP Registry. Who actually looks for vulnerabilities in it?**

Part of the answer is npm itself. Package registries such as npm, PyPI and Docker Hub host the code and binaries, and they perform their own security scanning and vulnerability detection. The MCP Registry (in preview) holds only metadata that points to your package. For example, an entry could map the "weather v1.2.0" server to `npm:weather-mcp`. It therefore delegates scanning to the package registry underneath. The other party it delegates to is downstream aggregators, such as Model Context Protocol (MCP) server marketplaces, which can run additional security checks on the servers they list.